**Q: My authorization server for MCP just received a `client_id` that looks like a web address. What am I supposed to do with it?**

A URL-formatted `client_id` is how a server detects a client using a Client ID Metadata Document, a JSON description that the client hosts at that HTTPS URL. Under SEP-991, a Model Context Protocol (MCP) proposal created 2025-07-07, your server SHOULD fetch the document. Two checks are mandatory: the server MUST validate that the fetched document contains a matching `client_id`, and it MUST validate that redirect URIs match those in the document.

Validating the URL and the IPs it resolves to before fetching prevents Server Side Request Forgery. SEP-991 is Final and historical; the current MCP specification has the authoritative rules.